# Before and after: daily habits that Claude Code 2.1.47 changed

Claude Code 2.1.47, released on February 18, 2026, adjusted several things that users touch every day. The table compares four of them with what came before.

| Area | Before 2.1.47 | In 2.1.47 |
|---|---|---|
| Teammate navigation | Shift+Up and Shift+Down | Shift+Down only, with wrapping |
| Resume picker, initial sessions | 10 | 50 |
| Config backup files | Home directory root | `~/.claude/backups/` |
| `chat:newline` keybinding action | Not available | Added |

**Navigation.** Teammates are the agents that cooperate in a multi-agent session. Moving among them was reduced to a single shortcut, and since Shift+Down wraps, the user could still reach every teammate.

**Resuming.** The resume picker lists past sessions that can be reopened. Its initial count grew fivefold to speed up session discovery.

**Backups.** The move to `~/.claude/backups/` was made to reduce clutter in the home directory. A script that looked for config backups directly in the home directory needed the new path after this release.

**Input.** A keybinding action is a named operation that a key can be assigned to. The `chat:newline` action made multi-line input configurable.

**Plan review in VS Code.** The plan preview, which displays the plan Claude proposes, improved in three ways. It refreshed on its own while Claude iterated. It accepted comments only when the plan was ready for review. It remained open when the user rejected the plan, which let Claude produce a revision.